A newsroom's research agent writes a note for every story it tracks. Many concern stories that ended long ago, others duplicate each other, and the count is climbing toward the ceiling. The developer wants to clear space before anything breaks.

The notes are memories in a Claude Managed Agents memory store (beta), which holds up to 10,000 of them; at that point writes to new memories fail. Pruning ahead of time avoids this. `DELETE /v1/memory_stores/{memory_store_id}/memories/{memory_id}` removes one stale or redundant memory. In Python, with `mem` as the outdated note and `store` as its store:

```python
client.beta.memory_stores.memories.delete(
    mem.id,
    memory_store_id=store.id,
)
```

From a terminal, the CLI equivalent is `ant beta:memory-stores:memories delete`. The deleted memory's versions belong to the store and are not removed with it, so the audit trail still covers that note.